# Which Compliance API activity type answers the question?

The Compliance API activity feed at `GET /v1/compliance/activities` accepts an `activity_types[]` filter. Start from what you want to know and pick the matching type.

**Was an admin API key removed?** Use `admin_api_key_deleted`. Its `admin_api_key_id` field gives the tagged ID of the key that was deleted.

**Did an admin act on requests for an MCP connector?** Use `admin_connector_request_resolved`. It is recorded when an admin approves or dismisses pending member requests to enable an MCP (Model Context Protocol) connector. Read `decision` (`"approved"`, `"dismissed"` or `"unspecified"`), the string `mcp_server_id` and the number `resolved_count`.

**What have members asked admins for?** Use `admin_request_created`, which covers seat upgrades, role upgrades, limit increases, requests to join the organization and end-user invites created by an organization member. The record carries a `request_type` string.

**Was a setup task's delegation withdrawn?** Use `admin_setup_checklist_step_delegation_cancelled`. It applies to the Claude Enterprise admin setup checklist, and `step` names the step whose delegation was cancelled.

**Did someone try an anonymous login on mobile?** Use `anonymous_mobile_login_attempted`, which records the attempt.

**Did an Anthropic employee access customer data?** Use `anthropic_access`, which records such access under a permitted access reason. The reason is in `reason_code`: `"incident_response"`, `"safety_review"` or `"unspecified"`. The optional `accessed_at` date-time says when the data was accessed.

Several types fit in one request:

```http
GET /v1/compliance/activities?activity_types[]=admin_api_key_deleted&activity_types[]=anthropic_access
```

A request that uses `activity_types[]` cannot also use `exclude_activity_types[]`.